**What is Vega, and who uses it? I saw it listed among Claude's customer stories.**

Vega is a cybersecurity startup based in North America, and its product is an agentic cyber defense platform built for enterprises. Its customers include Fortune 200 companies, global banks and leading healthcare providers. The Claude customer case study on Vega names the Claude Agent SDK as the Anthropic product involved and AWS as the partner. So although Vega is itself startup-sized, the organizations that it serves are large ones, and the platform relies on Claude for the reasoning behind its agents.